**Does Claude remember what I sent it in my last API call?**

No. The Anthropic API and Claude do not store conversation history or individual messages. Every request you make is completely independent, and Claude has no memory of previous exchanges when it handles a new one. If you ask a question now and send a second request a moment later, Claude sees only what the second request contains.

This property is called statelessness. When you want Claude to take earlier turns into account, your application has to store those messages locally and include them in the new request along with your latest message.